**Questions and Answers: IP, Regulation and AI in the Product Counsel Launch Framework**

These answers concern the Eight-Category Launch Review Framework in the launch-review skill of Anthropic's Product Counsel plugin (product-legal, claude-for-legal repository).

*What does the IP category examine?*
It asks about third-party code, third-party content and potentially infringing output. That covers new open-source dependencies, content such as stock images, fonts and datasets, and features whose output could infringe, including AI generation and user uploads shown publicly. Since some copyleft licenses create obligations inconsistent with a proprietary product, the specific license has to be researched. No new dependencies, no content generation and no user uploads means the category is skipped.

*Which sectors and places count under the regulatory category?*
Example sectors are health, financial services, children and students, insurance, telecommunications, employment and advertising. Jurisdictions include US federal, US state, EU, UK and other regions the product reaches, and the audience matters too. Accessibility and export-control regimes are considered where relevant. Claude is instructed to cite controlling primary sources and verify that they are current, because regulated sectors and jurisdictions change frequently. A launch with the same users, sectors and jurisdictions as the existing product skips it.

*When does AI governance apply?*
Whenever a launch uses AI in any form: third-party or internally built models, AI-powered vendor features, automated scoring or classification, generative content, recommendations or predictions. The category then asks whether the use case is in the registry, whether an AI impact assessment is done and whether vendor AI terms have been reviewed. The framework cautions that AI-specific rules are evolving and vary substantially by region and sector. If no AI component is detected, the category is skipped.